The `traceparent` header carries W3C trace context on a request to the Claude API, and it includes a sampled flag. That flag affects OpenTelemetry export: when it is off, the Claude API emits no span for the request. This applies even if the workspace is covered by an enabled destination, which is the configured OTLP endpoint that normally receives the API's spans.